**The turn failed early and the runner logged no warning**

During an auto mode test on a Claude Code self-hosted runner (v2.1.341 or later on runner and session), a turn can fail before Claude runs the test command, leaving no warning and no `auto mode server check` line in the log. A clean log doesn't clear the network path. Find out whether your gateway or proxy refuses model requests that ask for the server-side review; if so, configure it to let both the request and the results through. Team and Enterprise plans have self-hosted environments in public beta.